Claude subscribers who want to give a friend new to paid Claude a week of Pro may receive more passes over the 2026 holidays: two on Ultra, one on Max, including after a mid-offer upgrade from Pro. Three conditions apply. The subscription has lasted 31 days or more, a count that restarts after canceling and rebuying. Payment is on the web. Billing is not in Brazil, the EU, Iceland, India, Indonesia, Israel, Liechtenstein, Norway, South Korea, Switzerland or the UK. Delivered across the offer's first few days, these are the Holiday 2026 promotion's extra guest passes.